**Two wordings for an overfull context window**

A Claude Code conversation and its attached files can together grow larger than the model's context window allows. Someone working interactively then reads `Context limit reached · /compact or /clear to continue`, or a version offering just `/clear` if `DISABLE_COMPACT` is set. A `claude -p` run prints different text for the same condition, and the transcript records that text too: `Prompt is too long`. These are one error, not two. Its longer variants, including the compaction-failed message, begin with `Prompt is too long ·`.